`background_tasks_changed`, the TypeScript Agent SDK message that lists live background tasks (Claude Code v2.1.203 or later), has one ordering guarantee relative to per-task events. When a task ends, that task's `task_updated` and `task_notification` messages are delivered first, and the `background_tasks_changed` that removes the task from the list follows them. Apart from this case, its order relative to per-task events is unspecified, so a host shouldn't depend on any other sequence.